An end-to-end test for a pet-sitting message drafter passes on most runs and fails on a few. It links a test customer, confirms the status reads `connected`, and immediately sends a request charged to that customer. The failures are all `403` `user_profile_billing_not_authorized`.

Timing can explain it. In Claude Platform OAuth linked billing (beta), a new connection, the record tying a customer's Claude organization to your user profile, usually works at once but can take about 10 seconds after the code exchange.

Record when the exchange happened. If this error comes back within that window, wait until about 10 seconds have passed since the exchange, then send the request once more. One resend is the rule, not a loop. If the refusal persists, and the request is correct and isn't using an earlier connection's access token, send its request ID to Anthropic support.